**Answering a reset request for an unknown email**

"Don't reveal if email exists or not" is the code comment that explains why the authentication example in Anthropic's "Scaling agentic coding across your organization" raises no error when someone asks to reset the password for an unregistered address. The lookup finds no user, and the response is still marked successful:

```python
return {'success': True, 'message': 'Reset instructions sent if email exists'}
```

For a known user, the code generates a reset token and calls `_send_reset_email`. This logic is in the `request_password_reset` method of the sample `AuthSystem` class.